# Troubleshooting Claude Tag: Claude still answers after Respond in all channels is off

**Symptom.** In a Claude organization on the Enterprise plan, an admin turned off **Respond in all channels** on the **Slack** page of Claude Tag admin settings, yet `@Claude` mentions in one Slack workspace still get answers.

**Likely cause.** That switch is only a default, and a workspace or channel whose own enable switch is on keeps Claude. On the Enterprise plan, launching setup for a single workspace turns on **Enable Claude Tag in this workspace** for it. Someone may also have turned on a workspace or channel switch by hand. Turning one on routes that workspace or channel to the **New** version, meaning Claude Tag with bundles, skills, and custom instructions applied.

**Fix.** Make the workspace follow its parent again in either of two ways:

- On the **General** tab of the workspace's page, click **Use inherited setting** under the enable switch.
- On the **Advanced** tab, set **Claude Tag version** to **Inherit**. This option uses the parent's value and clears the workspace's own setting entirely, so on or off comes from the parent too. **Inherit** isn't offered on the **Slack** page.

If Claude still replies in a particular channel, check that channel's page, since its own switch may be on, and apply the same fix there.

**If Claude must stop everywhere.** Turn off **Enable Claude Tag in Slack** at the top of `claude.ai/admin-settings/claude-tag`. It stops Claude in every channel, and it stops direct messages as well.